The brewing assistant at a craft brewery has spent an hour planning autumn batches with the head brewer when the inventory system reports that one hop variety is out of stock. The developer's current workaround is to throw the conversation away and start over with a rewritten system prompt, which loses the planning done so far.

Claude Managed Agents handles this inside the existing session, the stateful interaction between the brewer and the agent. The application sends a `system.message` event between turns, carrying the stock notice as system-level context, and the conversation continues.

The event only appends context. The session's configured `system` field is fixed for the session's lifetime, so the original prompt stays as it was. When a different system prompt is needed from the start, it is set at session creation with `agent_with_overrides`.